`CMA_iterate_fix_failing_tests.ipynb` is the suggested entry point among the guided tutorials in the Claude Managed Agents cookbooks. Those tutorials teach the Managed Agents API surface end to end through realistic workflows and have no strict reading order. This notebook is a good first choice because it introduces every API shape the others build on, including agent, environment and session, file mounts, and the streaming event loop.